Charts 05 and 06 need the company's history and milestones, while chart 07 needs its management team and organizational structure. Chart 08 relies on the product portfolio, chart 09 on customer segmentation, chart 15 on sizing of the total addressable market (TAM), and charts 16, 17 and 18 on the competitive landscape. Confirming that the company research document covers each of these topics before charting is the Task 1 Verification step in Task 4 of the initiating-coverage skill, part of anthropics/financial-services.